# What stays Apple's and what moves to the model

Because Claude conforms to the `LanguageModel` protocol in Apple's Foundation Models framework, most of an app's session code is the same for Claude as for the on-device model. The Swift package that provides this, Claude for Foundation Models, is in beta and targets the OS 27 betas.

**Streaming.** `streamResponse(to:)` on a `LanguageModelSession` yields the answer in steps. Every element holds the whole response produced up to that moment. It is a snapshot, not a delta.

```swift
let stream = session.streamResponse(to: "Explain how tides work.")
for try await partial in stream {
  print(partial.content)
}
```

**Typed results.** A type marked `@Generable`, with `@Guide(description:)` on its fields, is requested through the `generating:` argument of `respond(to:)`. Claude's structured outputs feature produces the value, which appears in `response.content`. The chosen model's capabilities must include structured output.

**Client-side tools.** These are types that conform to `Tool`. They go in the session's `tools:` array, and the framework executes them on the device whenever Claude calls one:

```swift
let session = LanguageModelSession(model: model, tools: [FindRestaurantsTool()])
```

**Images.** A Claude model whose capabilities include image input declares the framework's vision capability. The app supplies image content through the standard session API, and the package translates it into the format the Claude API expects.

**The exception: server tools.** Web search, web fetch and code execution run on Anthropic's infrastructure. Since `LanguageModelSession` is Apple's type, the `serverTools:` setting lives on `ClaudeLanguageModel`. An app that wants one set of server tools in one conversation and another set elsewhere creates several `ClaudeLanguageModel` instances.